To tell why a dynamic workflow failed in Claude Managed Agents (beta), first check whether a run was ever created. A workflow refused at the start has no run. For one that did start, a broken workflow rule that isn't a limit yields `result.error.type: "program_error"`. Exceeding a server limit other than the thread, lifetime or open-run limits yields `result.error.type: "unknown_error"`. All three cases produce a `workflow_run.error` event, and in the two post-start cases that event comes before the run ends.